Step 6, "Iterate," is the last step of the skill creation process in the skill-creator skill, which sits in the financial-analysis vertical plugin of Anthropic's anthropics/financial-services GitHub repository. It comes after Step 5, in which the skill is packaged into a .skill file. According to skill-creator, users may request improvements after testing a skill. Often this happens right after they have used it, with fresh context of how the skill performed.